**Q: Our team hasn't decided whether to comment on a proposed rule. How does the regulatory-legal plugin's tracker record that, and when would we be reminded?**

It uses the `gap_type` value `comment-decision`. The gap-surfacer skill of the regulatory-legal plugin in Anthropic's claude-for-legal repository defines it as a pending pre-rulemaking decision: an ANPR (advance notice of proposed rulemaking) or NPRM (notice of proposed rulemaking) on which the team is deciding whether to file a comment. For these entries, `due` is the comment deadline.

The typical reminder comes 21 days before that date. This is tighter than the 30 days used for the compliance gap types `partial`, `full` and `new-policy`, and the skill's reason is that comment-drafting windows are short.